**Worked Example: Tuning Delivery in the Telegram Plugin for Claude Code**

A developer uses the Telegram plugin for Claude Code and wants three things: a sign that the bot received each message, long answers broken at paragraph boundaries, and every piece of an answer threaded under the question. All three go through `/telegram:access set <key> <value>`, which accepts the keys `ackReaction`, `replyToMode`, `textChunkLimit`, `chunkMode` and `mentionPatterns`.

The receipt comes first. `ackReaction` makes the bot react to an inbound message when it arrives. Telegram accepts only a fixed whitelist of reaction emoji and silently ignores anything else, so the developer picks 👀, which is on the list along with 👍, 🔥 and 🎉. An empty string would switch the reaction off.

```
/telegram:access set ackReaction 👀
```

Splitting is next. Telegram rejects messages over 4096 characters, and `textChunkLimit` sets the threshold at which a reply is divided into chunks. `chunkMode` picks the strategy: `length` cuts exactly at the limit, and `newline` prefers paragraph boundaries.

```
/telegram:access set textChunkLimit 4096
/telegram:access set chunkMode newline
```

Threading is last. Under the default `replyToMode` of `first`, only the opening chunk is threaded beneath the inbound message. The value `off` would send every chunk standalone. The developer wants `all`, which threads each one.

```
/telegram:access set replyToMode all
```

Running `/telegram:access` with no arguments prints the current state: the policy, allowlist, pending pairings and enabled groups.